A solo founder runs a hosted site where conference organisers upload session videos. Her page currently sits waiting until the transcript arrives, and the videos vary widely in size. She wants a sturdier design.

For Zoom AI Services Scribe, the `scribe` skill in the Zoom plugin for Claude makes two recommendations. First, hosted UIs should prefer an async request/polling wrapper around fast mode, the synchronous single-file call, instead of holding the browser open for the full upstream response. The page submits the request and then polls for completion. The reason is that hosted browser flows can time out before the upstream response returns.

Second, for larger or less predictable media, the skill prefers batch mode, which submits an asynchronous job with `POST /aiservices/scribe/jobs`. That advice holds even when the file is still within the formal fast-mode size limit of `100 MB`.